A developer who tries to tune sampling on Claude Opus 5.6 through the Claude API gets a 400 error in place of a response. The same rejection happens on Claude Sonnet 5.6, Claude Opus 5.5, Claude Opus 5, Claude Opus 4.8, Claude Opus 4.7 and Claude Fable 5, 5.1 and 5.2. The offending fields are `temperature`, `top_p` and `top_k`. For these models the remedy is to delete whichever of those fields the request body contains.